`dart-add-unit-test` is a skill in the Dart and Flutter plugin for Claude. It writes and organizes unit tests for functions, methods and classes, and it does so using `package:test`. The skill's description says to use it when creating new logic or fixing bugs, so that the code remains correct and regression-free.